**Last I checked, async `SessionStart` hooks in Claude Code dumped the same context into the chat on every resume. Still true?**

That describes versions before Claude Code v2.1.295. In those releases, resuming a session caused the identical text from an async `SessionStart` hook (a command hook with `"async": true`) to be added to the conversation once more, every time.

From v2.1.295 on, the hook still executes whenever `SessionStart` fires, but Claude Code drops its output if the `additionalContext` and `systemMessage` text matches what that hook last gave Claude, unless a synchronous `SessionStart` hook has added other text since. The text comes through again when it changes, or on the next run after a compaction or `/clear`. If you see duplicates on every resume, check whether your version predates v2.1.295.